# Shared Mode or Private Mode? Choosing How to Run mcpdo

`mcpdo`, the MCP Inspector v2 tool that keeps MCP connections open through the background daemon `mcpdod`, has two ways of distributing the bearer token that its daemon requires.

## Stay in shared mode when all your shells should see the same connections

Shared mode is the default. Whichever `mcpdo` command starts the daemon creates a random 256-bit token and passes it through the daemon's environment. The daemon then writes it to `mcpdod.token`, mode `0600`, in the daemon directory, where any `mcpdo` command run by the same user can read it. The permissions on that file are the trust boundary. The socket has the same boundary on Unix: a `0600` socket and lock file inside a `0700`, user-owned, non-symlink directory keep out other non-root users, while root and your own processes get through.

## Pick private mode when one shell needs its own connections

```sh
eval "$(mcpdo private)"
```

This makes a fresh `0700` directory under `$TMPDIR/mcp-conn-<uid>/` and exports `MCP_INSPECTOR_DAEMON_DIR` and `MCP_INSPECTOR_DAEMON_TOKEN` into the current shell, which then has a daemon and connections of its own. Since `$TMPDIR` can be shared, the parent `mcp-conn-<uid>` directory is checked for ownership and symlinks before use.

## Use neither mode alone when you distrust a process running as you

Private mode separates state between shells, but it is not a security boundary against other processes under your UID. Any of them that learns the directory can read the token. A hard boundary requires a separate user account or a container.

## What every command verifies first

Each `mcpdo` command issues a `hello` challenge on every connection before it sends anything, and the daemon must prove that it holds the same token. An impostor listening on the socket or pipe gets no credentials.